`dcf-model` is the skill in Claude's Model Builder plugin that creates DCF (Discounted Cash Flow) models for equity valuation. As described in the plugin's marketplace listing, it retrieves financial data from SEC filings and analyst reports. It then builds cash flow projections that include a calculation of WACC, the weighted average cost of capital.